Fail-closed matching means that in Claude Code's Manual permission mode, unmatched commands require approval by default. In the same mode, Claude Code asks before running a Bash command that it can't fully analyze. An allow rule for part of the command doesn't skip that prompt, including a rule such as:

```
Bash(git *)
```

Sandboxed commands in the sandbox's auto-allow mode are an exception and can run without the prompt.